# Worked example: pinning an older Opus version in Claude Code

An organization on the Anthropic API wants its Claude Code users on any Sonnet model plus Claude Opus 4.6. Its administrator sets this allowlist in managed settings:

```json
{
  "availableModels": ["sonnet", "claude-opus-4-6"]
}
```

The first entry is a model family. The second names a version. Entries may also be full IDs like `claude-sonnet-4-5-20250929`, and a version prefix matches later IDs that extend it by a segment: `claude-fable-5` would allow Fable 5, 5.1, and 5.2, but `claude-fable-5-1` would allow Fable 5.1 alone.

**A user runs `/model opus` or launches with `--model opus`.** The usual model for `opus` is blocked, so Claude Code selects Claude Opus 4.6, the newest permitted Opus, and shows a notice naming both models. This substitution applies to `opus`, `sonnet`, `haiku`, and `fable` on the Anthropic API and Claude Platform on AWS. Before v2.1.205, the alias was rejected or replaced even though an older version was permitted.

**A user runs `/model haiku`.** No Haiku version is permitted, so the switch is rejected with an error.

**A user launches with `--model haiku`.** Claude Code replaces the value at startup, warns with the requested and substituted model names, and starts on the default model. A blocked `ANTHROPIC_MODEL` or `model` setting is treated the same way, while a blocked `ANTHROPIC_DEFAULT_MODEL` is ignored.

**A user opens the `/model` picker.** Excluded models are hidden. If Opus 4.6 has no built-in row, it gets its own labeled row, unless a `modelPicker` lineup sets `replaceBuiltInOptions`. Before v2.1.199, typing `/model <id>` was the only way to select such an ID.